Ravi set up company logins for Claude through an LLM gateway at one subsidiary. A second subsidiary uses a proxy in front of Amazon Bedrock, and he expects to learn a new set of fields. He would also like users there to avoid the browser when they log in.

His earlier work carries over. For identity provider sign-in in Claude Desktop on 3P with Amazon Bedrock (Claude Desktop 2.7032.0 or later), `inferenceIdpOidc` takes the same fields as the gateway provider's `inferenceGatewayOidc`, and the identity-provider application is registered the same way.

To sign users in through the OS identity broker instead of the browser, he sets `inferenceIdpAuthFlow` to `broker`. This option works with Microsoft Entra ID only, so an Okta organization can't use it. With `broker`, Claude Code in the terminal can't use the proxy until browser sign-in is allowed.